New rules for uploaded blueprints are ready at a shipbuilder, and the developer wants a dry run. Existing denials of prompts and tool calls to Claude have to keep working during the trial.

Inference hooks, the Claude Enterprise feature that asks an AI security server to allow or deny traffic, offer **Shadow mode**, in which a deny blocks nothing. No files-only version exists, so choosing it would also stop blocking prompts and tool calls.

The alternative lives in the server. The developer keeps the current **Mode**, turns on **Check files** (beta), returns `allow` for each file frame (the message sent for a checked file), and logs the verdict the rules would have given. One risk comes with this: failed file frames count toward the circuit breaker, and a trip stops prompt checks too. When the logs look right, the server starts returning its real verdicts.